Global and multi-region endpoints are the ones to use for Claude Opus 5.6 on Claude Models on Google Cloud (Google managed). Regional endpoints there don't serve the model. The endpoint change is a migration step for applications starting from Claude Opus 4.6, Claude Opus 4.5 or Claude Opus 4.1, alongside setting the model ID to `claude-opus-5-6`.